Every Friday, Ingrid, a pharmacology researcher, sits with Claude and walks it through the same sequence one message at a time. It is faster than doing the job alone, yet nothing moves when she steps away for a meeting.

The Claude Academy course AI Fluency for Scientists (beta) explains the limit: in a chat the user directs every step, so the AI saves time only while the user is there. Its section "Learn to work agentically" covers the alternative, which is handing over a whole workflow and knowing whether the result can be trusted. By finishing that section, Ingrid would have a tested skill that does part of her work the way she would, along with an agent that reports on her field every week.